**`mcp_server_name` and `mcp_tool_use_id` (Managed Agents on Amazon Bedrock, beta)**

Both fields belong to `agent.mcp_elicitation`, the event an MCP server triggers when it needs a person to act. `mcp_server_name` is the server that asks; it matches an entry of `mcp_servers` on the agent whose thread made the call. `mcp_tool_use_id` is the id of the waiting call's `agent.mcp_tool_use` event, where the tool's name is found. For a call made by a child thread, that event may exist in the child's stream and not in the primary thread's stream.